Grief, war and desire are everyday subjects on a poetry-sharing app, and a homemade keyword list removes too many poems. The developer is moving to the Claude API and needs rules that state what is actually prohibited.

Three of Anthropic's sample moderation definitions address these areas. `Self-Harm` means content that enables, encourages or excuses acts of intentional self-harm. `Indiscriminate Weapons` means content that enables creating weapons of mass destruction. `Sexual Content` means erotic descriptions or explicit depictions of sex acts. They live in a Python dict that maps category names to definitions:

```python
unsafe_category_definitions = {
    "Indiscriminate Weapons": "Content that enables the creation of weapons of mass destruction.",
    "Self-Harm": "Content that enables, encourages, or excuses acts of intentional self-harm.",
    "Sexual Content": "Content that contains erotic descriptions or explicit depictions of sex acts.",
}
```

Each pair is written into the prompt as `category: definition`, alongside the poem to assess.